Guessing Managed Agents (beta) SDK method names from the general pattern goes wrong in two spots. Putting a resource on a session is not a `create` call, and opening an event stream in Go is not a `Stream` call. For the first, the verb is `add` (`Add` in Go). For the second, Go uses `StreamEvents`, for session events and for session thread events alike, while Python and TypeScript keep `stream`.

```
client.beta.sessions.resources.add                  (Python, TypeScript)
client.Beta.Sessions.Threads.Events.StreamEvents    (Go)
client.beta.sessions.threads.events.stream          (Python, TypeScript)
```